**Q: My issuer follows the JWT-SVID spec to the letter, so its tokens already have every claim Anthropic needs for Claude API federation, right?**

Spec conformance alone doesn't guarantee that. Anthropic's Workload Identity Federation (WIF) requires the `iss` and `iat` claims, and the JWT-SVID spec, which defines SPIFFE's signed JWT identity token, mandates neither one. You have to configure your SPIFFE implementation so that both are populated.

With SPIRE, `iat` needs no work because SPIRE sets it automatically. The `iss` value comes from the `jwt_issuer` setting in the SPIRE Server configuration:

```text
server {
    trust_domain = "prod.example.com"
    jwt_issuer   = "https://oidc-discovery.prod.example.com"
    # ...
}
```

For any other SPIFFE issuer, confirm that its tokens carry both claims before you federate.